**Preparing an EKS cluster for Claude Managed Agents sandboxes**

Hosting Claude Managed Agents sandboxes on EKS takes three preparations. Install the upstream Agent Sandbox controller along with its extensions. Make the network enforce NetworkPolicy, using either Cilium or the VPC CNI with network policy enabled. Build a node group for sandboxes that carries `cma.anthropic.com/sandbox-node=true` as both label and taint, and where containerd has a handler named `runsc` backed by gVisor's `runsc`. The `cma-sandboxes` chart then registers the `gvisor` RuntimeClass against that group when its settings file says `platform: eks`.